# Troubleshooting: misread fields in a Bedrock Managed Agents session

These entries cover the session object that Managed Agents (beta) returns on Amazon Bedrock.

**My check that the returned `s3_uri` equals the one I sent keeps failing.**
For an `s3_mount` resource (an S3 folder mounted into the sandbox), the response holds the resolved folder, not your template. `{session_id}` is filled in and the URI has exactly one trailing `/`. A request for `s3://acme-agents/outputs/{session_id}/` returns, for example, `s3://acme-agents/outputs/sesn_011CZkZAtmR3yMPDzynEDxu7/`. Substitute the session's `id` into your template before you compare.

**I use `mount_as` to see whether the folder is writable at this moment.**
The field cannot tell you that. `"read_write"` or `"read_only"` records the mode chosen when the session was created, which is used every time the sandbox starts. The folder's current mode is not reported there. A failed mount shows up in `session.error` events.

**`execution_identity` doesn't match my sandbox's execution role.**
They are separate roles. `execution_identity` is the IAM role that the session runs as:

```json
{"type": "aws_role", "role_arn": "arn:aws:iam::111122223333:role/ExampleRole"}
```

It is not the execution role of the sandbox named by `environment_id`, so a difference between the two is not an error in the response.

**I want an existing session to run as another role.**
The role is set at creation and does not change. Create a new session with the role you want.

**Can I get a session whose `execution_identity` is null?**
Not through a request. Null appears only for a session that was stored with no role, and no request can create such a session. The field is typed as optional and nullable, so a parser should still tolerate both cases.